A training coordinator once pasted a generated picture of a diagram into her onboarding deck. When a manager asked for one word to change, she couldn't edit it and had to remake the whole picture. She now avoids any graphic she can't adjust later.

Claude for PowerPoint avoids that problem. When she asks Claude, in its built-in chat, to turn a bullet slide into a visual layout, the result is made of native PowerPoint shapes and text boxes. It is not a static image. Every element can be moved, resized, recolored, and edited individually. If the manager asks for a new word in one block, or a different color on another, she selects that text box or shape and changes only that piece.